**Questions and Answers: Quantium's AI Executive Edge**

These answers draw on what Justin Spratt, Executive, AI Partnerships at the AI and data analytics company Quantium, said in a Q&A with Anthropic.

**What is AI Executive Edge?**
It is Quantium's C-suite GenAI (generative AI) training masterclass. The format is peer-to-peer: Quantium's own leadership team teaches other CEOs and executives in person.

**How long is a session?**
A session consists of three hours of practical training, delivered directly to C-suite executives.

**What do participants learn from?**
Some of the teaching material comes from Quantium's CEO, Adam Driussi, who spent significant time building his own digital twin and a digital advisory board.

**Why did Quantium create it?**
Spratt said it came out of a recurring pattern. Where organizations moved fastest and drew the most economic value from AI, their leaders were using it in their own executive work, not just sponsoring it for others.

**What problem does it respond to?**
When Anthropic asked about enterprises that left 2025 worried about their AI investments, Spratt pointed to C-level anxiety about pilots that had not turned into value, sometimes because big deals arrived with no execution plan or transformation roadmap. He argued that the rate-limiting factor at scale is change management, not technology, which is why leadership role-modeling and training are central to how Quantium works with clients.

**What changes in the room?**
According to Spratt, the conversation moves from "should we invest in AI?" to "where do we deploy this next quarter?"

**Is it offered to Quantium's clients?**
Yes. Quantium extended AI Executive Edge to its clients, training their leadership teams to use generative AI in their own roles.